**A bare line for students to partition**

When students should divide a line themselves, Anthropic's k12-lesson-differentiation skill uses `ticks: 0`, which produces a line with no tick marks and labels only at the `min` and `max` ends. That differs from leaving `ticks` out, where the default is 10 segments of even spacing. Optional `marks` can be supplied as well. These fields belong to the `number_line` block in `differentiation.json`, whose shape is:

```
{type: number_line, min, max, ticks?, marks[]?}
```